**How the ip-legal plugin lays out a matter's details**

Each client engagement in the ip-legal plugin (Anthropic's claude-for-legal repository) gets a record with six sections: Parties, Matter type, Key facts, Matter-specific overrides, Related matters, and Notes on confidentiality. Above them sit the Slug, the Opened date, the Status and a Confidentiality level of standard, heightened or clean-team. At the very top is a work-product header that varies by role, following `## Outputs` in the plugin config and `## Who's using this` in the practice-level CLAUDE.md. This layout is the matter-workspace skill's `matter.md` template.